An admin may want feedback from people working in Cowork, from people using chat, or from users on either surface. A Claude survey accommodates each case, since its creator decides during setup whether the question card shows in Cowork only, in Chat only, or in both. The surveys feature, found at Analytics > Surveys, is offered in beta to organizations on Enterprise plans.